**My siege run has been going for hours. Is there a way to peek at progress without interrupting it?**

There is. While `/math-proof:siege`, the multi-agent skill in Anthropic's math-proof plugin for Claude Code, is running, the file `state.md` in the run folder shows the current round. The run folder is `./math-proof-run/` unless you picked another. A second file can also appear: if the judge, the sub-agent that sets the goal and directs the rounds, proves its goal and then goes after a stronger one, the result already proved is copied to `result-so-far.md`. Reading these files fits the README's instruction to type nothing in the session beyond approvals while the run is in progress.